**Worked example: one compaction in a scraper-building chat**

A Python app chats with `claude-opus-5-6` about a web scraper and uses threshold compaction, the beta Claude Messages API feature that summarizes older context at a token trigger. The developer wants the latest exchange preserved verbatim, so each request pauses after compaction:

```python
response = client.beta.messages.create(
    betas=["compact-2026-01-12"],
    model="claude-opus-5-6",
    max_tokens=16000,
    messages=messages,
    context_management={
        "edits": [
            {
                "type": "compact_20260112",
                "trigger": {"type": "input_tokens", "value": 100000},
                "pause_after_compaction": True,
            }
        ]
    },
)
```

The value 16000 is chosen with the summary in mind, because `max_tokens` bounds the summary's length too.

Suppose the user asks for rate limiting and the input reaches 100,000 tokens. The response holds a `compaction` block with a summary. The app takes `messages[-3:]`, which is the previous user message, the previous assistant reply and the new rate-limiting request. It strips thinking blocks from the assistant reply and calls the result `preserved_messages`. The new history is `[{"role": "assistant", "content": [compaction_block]}] + preserved_messages`.

The user still has no answer, so the app sends the rebuilt list:

```python
response = client.beta.messages.create(
    betas=["compact-2026-01-12"],
    model="claude-opus-5-6",
    max_tokens=16000,
    messages=messages,
    context_management={"edits": [{"type": "compact_20260112"}]},
)
messages.append({"role": "assistant", "content": response.content})
```

To see the effective size afterward, the app can pass the same `betas`, `model`, `messages` and edit to `client.beta.messages.count_tokens`. It reads `input_tokens` for the current figure and `context_management.original_input_tokens` for the original one. That call, which goes to `/v1/messages/count_tokens`, honors the existing block and cannot set off another compaction.